**One more update when the agent works under another agent**

Tightening the permissions of an agent that takes part in multiagent orchestration requires a second change elsewhere. Until that change is made, new multiagent sessions keep running without the revised policy, even though the agent's own update succeeded. For Claude Managed Agents on Amazon Bedrock, currently in beta, the thing to change is any coordinator that lists the agent: update it so that it names the version the policy change produced.